Startup time in Claude Managed Agents (beta) improves when sessions return to a repo that was mounted before. Consider a nightly job that creates a new session against the same GitHub codebase each evening: the clone takes place during initialization, before the agent executes anything, and the later runs begin sooner. The cause is caching. Repositories attached as `github_repository` resources are cached, which shortens the start of future sessions using that same repository.